**Troubleshooting: `updated_at` on a telemetry destination doesn't match expectations**

This entry covers the `BetaTelemetryDestination` object of the Claude API (beta), which describes an OpenTelemetry endpoint that receives an organization's spans. Its `updated_at` field records the time of the last change to the destination's configuration or state.

**Symptom: spans are being delivered, but `updated_at` is old.**
The timestamp doesn't track deliveries, and changes to `delivery_health` leave it untouched. The most recent span delivery results are in `delivery_health.traces`, which has three fields: `last_success_at`, `last_error` and `last_error_at`. Read those to see how recent deliveries went.

**Symptom: deliveries reported an error, yet `updated_at` stayed the same.**
The cause is the same. A new `last_error` is a change to `delivery_health`, not to the configuration or the state.

**Symptom: `updated_at` moved, although the update changed nothing.**
Check whether the update set a header value. Headers are the request headers that the API sends with every delivery, typically the collector's authentication header. Any update that sets a header value changes `updated_at`, even when the value equals the previous one. A job that re-sends the same `authorization` value on every run moves the timestamp on every run.

**Symptom: a workspace joined or left the destination's list, and `updated_at` didn't move.**
Two kinds of edit behave differently here. Adding or removing a single workspace on the list doesn't change the timestamp. An update to the destination that changes the list does change it. An unchanged `updated_at` is therefore no proof that the workspace list is the same as before.